Pressing `x` in `/tasks`, or sending an SDK `stop_task` request, stops a Claude Code subagent in a way that prevents auto-resume. If Claude later messages that subagent, the message is refused and Claude is told the agent was cancelled. You can resume it yourself by typing into its transcript while its row is still in the subagent panel, which appears below the prompt input in the terminal. After that, a message from Claude can auto-resume it again.